**Q: I'm fairly new to ESLint. I copied the React + TypeScript + Vite scaffold from anthropics/riv2025-long-horizon-coding-agent-demo and want to build a production app on it. Should I change the lint setup?**

Yes. For production applications, the template's README recommends enabling type-aware lint rules. Remove `tseslint.configs.recommended` and replace it with `...tseslint.configs.recommendedTypeChecked`. If you want stricter rules, use `...tseslint.configs.strictTypeChecked` as the alternative. `...tseslint.configs.stylisticTypeChecked` is an optional addition for stylistic rules. All three go in the `extends` array:

```js
extends: [
  // Remove tseslint.configs.recommended and replace with this
  ...tseslint.configs.recommendedTypeChecked,
  // Alternatively, use this for stricter rules
  ...tseslint.configs.strictTypeChecked,
  // Optionally, add this for stylistic rules
  ...tseslint.configs.stylisticTypeChecked,
],
```

The repository is archived, and its main README says to treat the code as a starting point, not a production-ready template.